`ga4-freshness-realtime-triage` is a skill in GA4 Skills by Automations.app, a Claude marketplace plugin for Google Analytics 4 (GA4). It handles GA4 realtime monitoring, daily/intraday data freshness, delayed processing and attribution revisions. The skill distinguishes among three situations: unavailable data, provisional figures and verified incidents.